`kubectl apply` installs of a Claude Enterprise MCP tunnel have their own cleanup task after a compromise: delete from the cluster the resources in that install's manifests. Do this ahead of deleting the stored credentials, so that nothing from the install can still run. For steps that give no `kubectl apply` instructions, including with Kustomize, follow the Helm instructions, such as those for deleting the Secrets.